Staff see a Google page but use Okta for everything else

At a publishing house, editors log in to all their tools through Okta. After the help desk lead, Jonas, enables in-app Google sign-in for Claude Desktop on 3P with Google Cloud's Agent Platform (formerly Vertex AI), editors land on a Google page. He looks for a way to point the sign-in directly at Okta.

In-app Google sign-in always opens Google's authorization endpoint, because Google Cloud's Agent Platform accepts only access tokens issued by Google. What Jonas can change is who checks the user's identity. He configures Cloud Identity as a broker between Google and the company's identity provider (IdP), so editors authenticate with Okta instead of a Google password. The same arrangement works for Microsoft Entra ID, Ping, or an in-house SAML IdP.

If he prefers not to provision Google identities, in-app Workforce Identity sign-in is the recommended alternative.